A daily horoscope app produces three sentences per star sign. Since the move to Claude Opus 5.6, its owner sees more billed output than those sentences explain. The `thinking` blocks in the responses are empty, so he had assumed they were free.

Empty blocks still have a cost. Claude Opus 5.6 thinks on every request, and its thinking tokens are billed as output tokens even when their text isn't returned. Thinking can't be disabled on this model, so the way to spend fewer thinking tokens is the effort level, which controls how much the model thinks. The levels are `low`, `medium` (the default), `high`, `xhigh` and `max`. In the Python SDK:

```python
client.messages.create(
    model="claude-opus-5-6",
    max_tokens=16000,
    output_config={"effort": "low"},
    messages=[{"role": "user", "content": "..."}],
)
```

Thinking tokens also count toward `max_tokens`, so the limit must leave room for them.